**Claude's code execution tool only does Python, right? I need shell commands and some non-Python source files, so I figured it was off the table.**

Python-only describes the original version of the code execution tool. Version 2, launched in beta on the Claude Platform on September 2, 2025, replaced that original tool with a broader one. It offers Bash command execution and direct file manipulation, and those capabilities include writing code in languages other than Python. Both of your requirements are covered: Claude can run shell commands through Bash, and it can write the non-Python source files.